Anthropic staff or an automated process can shift the migration deadline of a domain claim that is still pending, pushing it to a later date or pulling it to an earlier one. Both directions are logged under the same activity type in the Claude Compliance API, available from `GET /v1/compliance/activities`. That type is `domain_claim_deadline_updated`, and its object is named `DomainClaimDeadlineUpdated`.